**Logging the real size of a prompt**

A logger that saves only `input_tokens` would record 50 for a Claude API call that actually processed 100,050 tokens: a 50-token user message after the breakpoint, plus 100,000 tokens served from the prompt cache and none newly cached. Recovering the true figure takes all three `usage` fields added together, which yields the total input tokens:

```text
total_input_tokens = cache_read_input_tokens + cache_creation_input_tokens + input_tokens
100,050            = 100,000                 + 0                           + 50
```